Continuation is the alternative to labeling a truncated Claude Messages API response. After `stop_reason` comes back as `max_tokens` (the request's token limit) or `model_context_window_exceeded` (a full context window), an application can have generation carry on from the point where the response ended. Appending a notice that the output is incomplete remains the other choice. When the request enables Resumable Messages, which are in beta, that feature's own steps apply to both values.